**Is Claude Managed Agents GA yet? Which beta header goes with it?**

It isn't generally available; Claude Managed Agents, Anthropic's managed replacement for a hand-written agent loop, has beta status. The beta header value for it is:

```
managed-agents-2026-04-01
```

The beta status also shows in the Python SDK, where the calls sit under the `beta` namespace, such as `client.beta.agents.create()` and `client.beta.sessions.create()`. Take care not to confuse the header with `agent_toolset_20260401`. That similar-looking string is the tool type you put in an agent's `tools` list, while `managed-agents-2026-04-01` identifies the beta feature.